A newer version number is no guide to support for 300k output tokens. Claude Opus 5.5 and Claude Sonnet 5.5 are listed as supporting it, while Claude Opus 5.6, Claude Sonnet 5.6, Claude Fable 5.2 and Claude Fable 5.1 are not. The other supported models are Claude Opus 5, Opus 4.8, Opus 4.7, Opus 4.6, Sonnet 5, Sonnet 4.6 and Haiku 5.5. The larger limit is a beta on the Message Batches API, turned on with the `output-300k-2026-03-24` header. Claude Fable 5.1's 128K figure is its synchronous Messages API limit.